**Why would orchestrating lots of agents need different tooling from an ordinary chat window?**

Because a tool built around one conversation falls behind once many agents are running, according to Bradley Axen, Block's Head of AI Capabilities. In his October 2026 interview with Anthropic, he said model orchestration is a big part of how Block builds things and that it calls for new tools: some interfaces are very single-conversation focused and don't keep up with someone who has 45 agents working with them all the time. Block has multi-agent workflows in Buzz, its open-source workspace for humans and AI agents. Axen said Block believes the future is multiple people talking to many agents, with the organization picking efficient models for routine tasks and frontier models for bigger problems.